Update Service Account in the Claude API treats `null` differently in its two body parameters. For `description`, `null` clears the text, which is then stored as an empty string. For `organization_role`, `null` leaves the org-level role unchanged. The following body therefore wipes the description and does nothing to the role:

```json
{
  "description": null,
  "organization_role": null
}
```